Dele has four unrelated chores on his list: bump a dependency, rename a module, add missing tests, and work out how login is implemented in a repository he has never checked out. His habit is to juggle several worktrees and terminal windows.

Claude Code cloud sessions, started at claude.ai/code, fit the whole list. Independent tasks can run at once, each in its own session and branch, with no worktrees to manage. Claude clones the repository fresh every session, so the unfamiliar project needs no local checkout, and tracing the login code is the kind of codebase exploration these sessions handle well. The rename and the tests are well-defined tasks that need little steering, so Dele can submit them, do something else, and review later. Access requires Pro, Max, Ultra, Team, or an Enterprise seat that includes Claude Code.